The written threat model in the Anthropic Cyber Defender Program Requirements (version 1.0, effective November 16, 2026) is required for Offensive Constrained Offerings only. It identifies reasonably foreseeable vectors for misuse of a Program Model through the offering, including compromise of credentials capable of invoking a Program Model and use for other than cyber-defensive purposes. Each vector is mapped to preventive and detective controls. The customer updates the threat model at least annually and before any material change, and provides it to Anthropic with each submission.